Where does the login server's address belong when the tunnel runs on Kubernetes? A platform engineer at an online language school needs Claude Enterprise to reach a private identity provider through an MCP tunnel managed by Argo CD.

For Helm, Argo CD or `kubectl apply` deployments, the route sits under `gateway.config.routes` in the chart values, next to the MCP server's route:

```yaml
gateway:
  config:
    routes:
      docs: http://docs-mcp.example.corp:8080
      auth: https://sso.example.corp:8443
```

The engineer turns off Argo CD's automated sync for these steps and carries them out on each cluster that runs the tunnel stack. She also asks the identity team whether some address serves nothing but the OAuth endpoints. She would route there if possible, because every path on a route's internal host and port is exposed to Claude and to any process that can reach the proxy.